Claude is silent in a real-estate agency's listings channel on Slack. The admin's script shows `enabled` as `false`, but he can't tell whether the channel itself holds that value or received it from above.

The Claude Tag API (beta, Claude Enterprise organizations only) answers this in the `sources` object of a channel read with `include_inherited` set to `true`. The source `type` names the origin:

- `slack_channel`, with `slack_channel_id`: the channel's own value.
- `slack_workspace`, with `slack_workspace_id`: inherited from the workspace.
- `slack_default`: the Slack defaults, the organization-wide values set in claude.ai.
- `default`: the built-in value, used because no level sets one.

In his response, this entry shows that the workspace turned Claude off:

```json
"enabled": {
  "type": "slack_workspace",
  "slack_workspace_id": "slws_011CZkZnWa7xPc3uJfZe5LgT"
}
```

The two similar names differ: `slack_default` is the organization's choice, and `default` is nobody's.